The Model Safety Disclosure Program, Anthropic's HackerOne program for model safety issues in Claude, takes reports of jailbreaks, prompt injections, and harmful outputs. All three are named as kinds of model safety issue that belong in the program. The program policy sets out its scope, and Anthropic asks reporters to review that policy before they submit a finding.